Certificates and the tunnel token for an MCP tunnel on Claude Platform (research preview) can be produced by a program that already ships with the proxy's image. Anyone who has the `mcp-proxy` image also has this program, a binary called `setup`. First-time provisioning goes through its `init` subcommand, and later replacement of the server certificate goes through `renew-cert`. Those are the two subcommands documented for it.